**Are Admin keys stuck with an unlimited lifetime, or do they get the same choices as regular keys?**

*I run our Claude Console organization and only ever hear about expiry for developer keys.*

Both kinds of key got the option on July 8, 2026. From that date, the Claude Console let you pick an expiration while creating either an API key (on the API keys page, platform.claude.com/settings/keys) or an Admin API key (on the Admin keys page, platform.claude.com/settings/admin-keys). You choose one of three things at creation time: a preset, a custom duration, or **Never**. An expiring key is therefore optional, since **Never** is one of the choices. Keys that your organization had already created before the release were unaffected by the change.